**We watch hiring as a sign of which companies are growing. Am I right that the Crustdata plugin can show what a specific company has open right now?**

You're right. Job postings and hiring signals are one of the areas that the Crustdata plugin for Claude covers, and it offers two ways to get at them. The first is a search of job listings by company, title, location and posting date. The second is pulling a company's live openings, which is the option that fits your case of checking what one company currently has open.